**Q: Suppose the model asks for a click, some typing and one of my own non-desktop tools in a single turn, and the click fails. I assumed the TypeScript tool runner would abandon the whole turn. Is that right?**

Only partly. With the computer toolset (`computer_toolset_20260801`), the Anthropic TypeScript SDK's beta tool runner, `beta.messages.toolRunner()`, runs a turn's computer actions in order and stops at the first one that fails or is refused. In your example, the failed click means the typing that follows it is never executed. The stop applies only to computer actions, though: other tools requested in the same turn still run, so your own tool is called as usual. A click that was refused has the same effect as one that failed.